Consider a support tool that answers questions from product guides and shows readers the paragraph each answer relies on. The team building it also wants to check answers against the guides. Both needs call for the exact supporting text to be returned alongside Claude's claims. On the Claude API, that comes from supplying the guides as PDF, plain text or custom content documents and enabling the citations feature on each of them.